`checkout` on a `github_repository` resource holds a branch or a commit. Claude Managed Agents (beta) checks out that state of the GitHub repository for the session, and the root `.claude/skills` directory as it exists in that state supplies the skills loaded at session start. When the resource has no `checkout`, the repository's default branch is used. The scan happens once and only in cloud sandboxes, and commits pushed afterward are not picked up.